**Apply Changes and Export in Claude Desktop on 3P**

**Apply Changes** and **Export** are two ways to use a configuration built in the in-app configuration window for Claude Desktop third-party inference. **Apply Changes** writes the configuration to the current device only and relaunches the app into it. This is the single-machine setup path, meant for evaluation and pilots. The **Export** menu generates deployment artifacts for a fleet of devices, which are then distributed with MDM (mobile device management) or a bootstrap server.